# Handover note: looking after our Safety Cases key

*An example note from an outgoing Claude Console organization admin to a successor.*

You inherit the credential that our tooling uses to call the Safety Cases API (beta, part of the Compliance API) on Claude Platform. Safety Cases are cases that Anthropic sends us to investigate and answer.

**What the credential is.** It is an ordinary Console Admin API key. An organization admin creates it, and there are no scopes to select. Because ours was made while the API was available to us, it came with `read:compliance_review_cases`, for listing and reading Safety Cases and Safety Notices, and `write:compliance_review_cases`, for responding to a case.

**What else it can do.** Please don't think of it as a single-purpose key. It retains everything a Console Admin API key does, and managing workspaces is one example.

**Why I was strict about new keys.** As long as the API is available to our organization, each new Console Admin API key gains Safety Cases access, whatever its creator meant it for. Keep the group that can create and hold these keys small, and delete the ones we no longer need.

**Keys that won't work.** A key dating from before the API became available never picks up access later. Keys of a test organization don't get it.

**If we are placed under a parent organization.** Keys created before we join lose their access and receive 403. Creating another Console Admin API key resolves it. Being under a parent does not widen the key's view either: it reaches the Safety Cases of its own organization and no others.